**`container_upload` and the other block types that accept a `file_id`**

`container_upload` is one of three Messages API content block types that can reference a Files API upload by its `file_id`; `document` and `image` are the other two. The Files API is available on every Claude model, and a `file_id` reference works on any model that supports that file's type. Images, for example, are supported on all current Claude models. The block type has to suit the file. An image file placed in a `document` block is refused with a 400 Invalid file type error.